Your first save of a workspace with a newly chosen bucket triggers another round of verification. For Enterprise Frontier Safeguards (beta) customer-owned storage on Amazon S3, which keeps a workspace's Sealed Safety Data in your own cloud account, Anthropic checks the bucket at that moment and may refuse it. The failed checks then appear in a Claude Console dialog. These are repeats of the checks behind **Test setup**, which is why an earlier pass there is no promise that the save goes through.